An operations engineer at a game studio wonders what happens to a job in his self-hosted sandbox queue when it was never acknowledged, for example because a machine went down. He wants to know how old such a job must be before a poll takes it back.

On the Claude API's beta Poll for Work endpoint, `GET /v1/environments/{environment_id}/work/poll`, the optional query parameter `reclaim_older_than_ms` controls this. Unacknowledged work items older than that many milliseconds are reclaimed. Leaving it out applies the default of 5000 ms, and the smallest accepted value is 1.

```bash
curl "https://api.anthropic.com/v1/environments/$ENVIRONMENT_ID/work/poll?reclaim_older_than_ms=10000" \
    -H 'anthropic-version: 2026-10-21' \
    -H 'anthropic-beta: managed-agents-2026-04-01' \
    -H "Authorization: Bearer $ANTHROPIC_API_KEY"
```

This request sets the threshold to 10000 ms. Direct calls are unnecessary when he uses the pre-built environment worker from the SDKs and CLI, which polls automatically.